The plugin-dev hook-development scripts README describes a typical workflow of seven steps for a Claude Code hook: (1) write the hook script, (2) lint it, (3) create test input and edit it as needed, (4) test the hook, (5) add it to `my-plugin/hooks/hooks.json`, (6) validate the configuration, and (7) test in Claude Code.

```bash
vim my-plugin/scripts/my-hook.sh
./hook-linter.sh my-plugin/scripts/my-hook.sh
./test-hook.sh --create-sample PreToolUse > test-input.json
./test-hook.sh -v my-plugin/scripts/my-hook.sh test-input.json
# Edit my-plugin/hooks/hooks.json
./validate-hook-schema.sh my-plugin/hooks/hooks.json
claude --debug
```